**Integrity checks in the C2 build**

The integrity checks in path C2 of Claude for Manufacturing's rfq-to-quote skill run before and after a model is built from a drawing in Fusion. The first lists bodies and sketches read-only, and a fresh document should list none. Anything present means the add-in is replaying an earlier script, so Claude is told to stop and ask the user to restart Fusion. The second confirms by name that every new body and sketch was created by this step. Anything else is foreign geometry and fails the step for that line; both lists are recorded and the user is told to restart Fusion.